**Q: I tried `"tool_choice": "get_weather"` on the Claude API as a plain string. What is it supposed to look like?**

`tool_choice` takes an object. To force one particular tool, give it the type `tool` and put the tool's name beside it:

```json
{
  "tool_choice": { "type": "tool", "name": "get_weather" }
}
```

Two conditions decide whether this works. The model has to accept forced calls: Claude Haiku 5.5 does, while models such as Claude Opus 5.6 and Claude Sonnet 5.6 return a 400 error. The request also can't use manual extended thinking (`thinking: {"type": "enabled"}`), which rules out forcing on any model. When either condition isn't met, switch to `auto` and describe in the prompt when to use the tool.